# Decision guide: the full problem-selection workflow or a single skill?

The Bio-Research plugin in Anthropic's knowledge-work-plugins GitHub repository includes a skill called scientific-problem-selection. One of its reference files, Skill 9, is titled "Meta-Framework - Complete Problem Selection Workflow." Skill 9 is a meta-skill: it leads a user through Skills 1-8 systematically and iteratively, from ideation through execution planning, with literature searches built in and coherent documentation along the way.

**Choose the complete workflow when:**
- you are starting a new project from scratch;
- an existing project needs a major pivot or reframe;
- a grant or fellowship application requires systematic planning;
- you are preparing for a thesis committee meeting;
- you are planning a startup company;
- you want a comprehensive, documented problem selection process.

**Choose an individual skill when:**
- you are at one specific stage, for example needing only risk assessment;
- a quick consultation on one aspect is enough;
- one component of an existing plan needs updating;
- you are teaching or learning a single concept.

**Check the time cost.** Skill 9 estimates 1 week of focused, full-time work for the intensive route and 4-6 weeks when the work is distributed alongside other commitments. Iterations add 50% more time. Its own case for the expense reads: "You'll invest time once to save years of potential missteps."

**Check your willingness to change course.** The framework tells users during preparation that their assumptions will be challenged and that the initial idea may turn out to need major revision. It treats that discovery as the point of the exercise, on the reasoning that it is better to know now than after 2 years. It also sets a condition: intellectual honesty is required, and the process works only if the user is rigorous.